**Telling classifier decisions from permission rules in telemetry**

Hannah builds observability dashboards and collects OpenTelemetry events from her team's Claude Code sessions. When a tool call is blocked, she cannot tell whether a permission rule did it or the classifier used by auto mode, the permission mode in which a classifier checks tool calls.

Claude Code 2.1.301 added fields to the OpenTelemetry `tool_decision` event for this purpose. `classifier_verdict` and `permission_mode` let auto mode classifier decisions be told apart from permission rules.

A third field, `classifier_category`, names the built-in rule that a classifier block matched. It has a condition: it is added when `OTEL_LOG_TOOL_DETAILS=1`. To see which built-in rule caused a block, Hannah sets:

```bash
export OTEL_LOG_TOOL_DETAILS=1
```

She can then group her `tool_decision` events by verdict, permission mode and matched rule.